Creating a Zoom Docs document through the main `zoom-mcp` server is an outdated pattern, and the Zoom plugin's tool reference in the anthropics/knowledge-work-plugins repository cautions against following older examples that show it. Document work now has its own home in the plugin. The documented tools `create_file_with_content` and `get_file_content` are both exposed by a dedicated Zoom Docs MCP server named `zoom-docs-mcp`.